# Code review: counting controls from the security posture response

This Python snippet summarizes the parsed JSON (`posture`) from the Compliance API endpoint `GET /v1/compliance/organizations/{organization_id}/security_posture`.

```python
for control in posture["controls"]:
    status = control["status"]
    if status not in KNOWN_STATUSES:
        raise ValueError(status)
    if status in ("failed", "not_evaluated"):
        print(control["id"], "setting is below the recommended value")
```

**Comment 1: do not raise on a new status.** The `status` field says why a control has its `rating`, and further values can be added. A control with an unknown `status` should be counted by its `rating`.

**Comment 2: `not_evaluated` is a read problem.** It means that the setting behind the control could not be read, or that another setting, the one deciding whether the control applies, could not be read. Nothing was established about the value.

**Comment 3: the message for `failed` claims too much.** That status means the current value does not meet the recommended value, but it can also result from an attestation that this endpoint does not return.

The revision spells out all 13 documented statuses:

```python
KNOWN_STATUSES = {
    "attestation_not_enabled", "attested_accepted_risk", "attested_completed",
    "descriptive", "exceeds_baseline", "failed", "failed_check_accepted_risk",
    "matches_profile", "not_applicable", "not_attested", "not_evaluated",
    "passed", "review",
}

counts = {}
for control in posture["controls"]:
    rating, status = control["rating"], control["status"]
    counts[rating] = counts.get(rating, 0) + 1
    if status not in KNOWN_STATUSES:
        print(control["id"], "unknown status, rated", rating)
    elif status == "not_evaluated":
        print(control["id"], "a setting could not be read")
    elif status == "failed":
        print(control["id"], "failed: check the value and attestations")
```

Totals now depend on `rating` alone, so an added status still lands in a count. An unknown `rating` gets its own key and should be read as not passed.